Tasting notes for a coffee subscription are written by Claude on Amazon Bedrock. The founder also has an old Anthropic account from early experiments, and asks the developer to "hook that one up to AWS" so the team can use Claude Platform on AWS, the Anthropic-operated offering billed through AWS Marketplace.

That conversion isn't possible. Signing up for Claude Platform on AWS creates a new Anthropic organization, and an existing Anthropic organization can't be turned into one. The developer should plan the migration around the organization created at sign-up.

This step has no counterpart in the team's Bedrock setup. Neither Bedrock integration, `bedrock-mantle` (the Messages API) nor `bedrock-runtime` (InvokeModel and Converse), requires an Anthropic organization at all, so the tasting-notes service has been running without one.